Twenty-six departments at a city government have each packaged their own report procedures for Claude. The developer of the shared staff assistant planned to attach all twenty-six packages to every call.

These packages are custom Agent Skills, which are uploaded folders of instructions, scripts, and resources. A single Messages API request can include up to 20 Skills in its `container` parameter, so the full set of twenty-six does not fit in one call.

The cap applies to each request. The assistant can therefore pick the Skills relevant to the signed-in employee's department and place no more than 20 entries in the `skills` list inside `container`. Every entry needs a `type` and a `skill_id`, and may add a `version`. The request also needs the code execution tool in its `tools` array and a model that the tool supports.